**Four tables compared: what each one sets side by side**

The equity research report template of the initiating-coverage skill, found in the equity-research plugin of Anthropic's anthropics/financial-services repository, uses several tables that organize a company's numbers along different lines. The projected model compares years, the fundraising history compares funding rounds, the competitive table compares companies, and the scenario table compares cases.

| Table | Rows | Columns |
|---|---|---|
| Projected Financial Model | Revenue and growth %, gross profit and margin %, EBITDA and margin %, free cash flow (FCF) and FCF margin % | 2025E through 2029E |
| Fundraising History | Seed, Series A, Series B and later rounds | Round, date, amount, valuation, lead investor(s) |
| Competitive Comparison Table | Revenue, growth %, market share, gross margin, key differentiator | The company and four competitors |
| Scenario Analysis | Bear, Base and Bull cases | Enterprise value, equity value, price per share |

Each table sits in a different setting. The projected model is the core of the forward projections, which the template sets at 3-5 years. The fundraising history is meant for private companies, and it comes with a chart of valuation evolution plus three current metrics, namely the latest valuation, the implied valuation multiple and a comparison to public peers.

The competitive table belongs to Competitive Landscape. It is preceded by a 2x2 competitive positioning matrix and followed by 2-3 paragraphs analyzing strengths and weaknesses, market positioning, share gains or losses, and competitive moats. The three-case table of enterprise value, equity value and per-share price is part of the DCF (discounted cash flow) Analysis, where it comes after the sensitivity heat map.